**platform.claude.com: where Claude API keys come from**

platform.claude.com is the address of the Claude Console, and it is the first stop for a developer who wants to call the Claude API. The Console issues the API key, the credential a developer obtains before sending any request. Getting the key comes ahead of the other setup steps for a TypeScript project, which are saving the key in a `.env.local` file and installing the SDK with `npm install @anthropic-ai/sdk`. The key belongs in that environment file rather than in source code, since hardcoded keys end up leaked on GitHub.